**Check GitHub tool policies before updating to Claude Desktop 19.28495.1**

A policy line written earlier can start working the moment a device updates to Claude Desktop 19.28495.1 or later on third-party inference. To have Claude ask before every call to one of the built-in GitHub connector's seven irreversible tools, such as `merge_pull_request` or `delete_repository`, an admin should change that tool to `ask` ahead of the update. From that version on, following the rules used for the Microsoft 365 send tools, the app honors a `toolPolicy` `allow` that names the irreversible tool exactly.